**F6 does nothing in the editor**

Priyanka, a help desk technician, gets a ticket from a Windows user who presses F6 in a Claude Slides deck in his browser and sees no movement between the editor's areas.

A likely cause is the browser, because some browsers keep F6 for their own toolbars. For that reason, Claude Docs, Claude Slides, and Claude Design each accept a second shortcut as well: Cmd+F6 on Mac, or Ctrl+F6 on Windows. Whenever F6 alone does nothing, that combination is the one to use.

She tells him to press Ctrl+F6. In Slides and Design, it moves to the next area of the editor, such as a toolbar or the properties panel, and adding Shift moves to the previous one. In Docs, it moves from selected text to the formatting toolbar, and Shift doesn't apply there.